**OAuth sign-in setup and Tunnel OAuth configuration: when they replace the connector steps**

Setting up OAuth sign-in and setting the Tunnel OAuth configuration are two procedures that take the place of the standard custom connector steps for a Claude Enterprise MCP tunnel. Both apply only when the OAuth authorization server is inside your network or its source-IP allowlist blocks Anthropic. Set up OAuth sign-in if the authorization server has no route on the tunnel. Set the Tunnel OAuth configuration if it has a route but no split metadata.